A `400` error on a Claude Managed Agents memory store call can come from sending two beta headers at once. On the Claude API, Claude Platform on AWS and Claude Models on Google Cloud (Anthropic managed), pairing `managed-agents-2026-04-01` with `agent-memory-2026-07-22` triggers it. Code that manages its own beta headers fixes this by replacement, not addition: drop `managed-agents-2026-04-01` from calls to memory stores (the beta resource for cross-session memory) and send `agent-memory-2026-07-22`.